Starting a new web application that is ready for Domino calls for proxy-compatible settings and a configured `app.sh` file. The Domino Data Lab plugin in the Claude marketplace has a command that takes care of both while it initializes the app, which can be built with Vite+React, Streamlit, Dash, or Flask. The command is:

```
/domino-app-init
```